Claude Code is the example that Anthropic's Code Modernization Playbook gave of a new kind of agentic coding tool. The playbook described Claude Code as leveraging advanced coding models like Sonnet 4 and Opus 4.1. It said that the emergence of tools like this one marked "a paradigm shift in how organizations approach legacy system transformation."